**What does an attachment object look like in hillclimb's state.json, and do I have to declare the file type?**

Declaring the type is optional. In the hillclimb state schema (v2), an `Attachment` describes an artifact shown in the eval report, and it has this shape:

```ts
{
  kind?: "image" | "svg" | "html" | "pdf" | "json" | "text" | "code"
       | "file" | "url",
  ref:  string,
  alt?: string,
}
```

`ref` points to the content. `kind` takes one of the nine values listed, and when you omit it the kind is inferred from `ref`. `alt` is an optional string. An object as small as `{ "ref": "inputs/diagram.svg" }` therefore fits the shape. The kind determines how the report displays the artifact, for example inline for `image` and `svg`.